**Planning note: caching search results across services in five languages**

*Goal.* Five services call Claude through Anthropic's SDKs, and each has a document-search tool. The team wants `cache_control` metadata on the search output to enable prompt caching. The beta tool runner, which executes tools and returns their results to Claude, allows results to be modified before they are sent, whether to add such metadata or to transform the output. How far that goes depends on the SDK.

| Service language | Can it edit the `tool_result` block? | Plan |
|---|---|---|
| Python | Yes | Get the result, edit it, append it explicitly |
| TypeScript | Yes | Get the result and mutate it in place |
| Go | No hook for the outer block | Set `cache_control` on inner content blocks |
| C# | Not currently supported | No edit through the runner |
| Rust | No tool runner | Use the manual tool-use loop |

*Python.* While iterating over the runner, when `message.stop_reason == "tool_use"`, call `runner.generate_tool_call_response()`. It returns a dict shaped `{"role": "user", "content": [...]}`. Set `block["cache_control"] = {"type": "ephemeral"}` on each `"tool_result"` block, then call `runner.append_messages(message, tool_response)`, which keeps the runner from appending the original.

*TypeScript.* On `message.stop_reason === "tool_use"`, call `await runner.generateToolResponse()`, confirm that `content` is not a string, and assign `block.cache_control = { type: "ephemeral" }` to the `tool_result` blocks. The runner appends the assistant message and the mutated response itself, so `pushMessages` isn't needed.

*Go.* The handler places `cache_control` on the content blocks that it returns, which sit inside the `tool_result` block.

*C#.* The runner constructs `tool_result` internally and offers nothing to alter it before it is appended.